Passing one LLM call's output into the next call needs only a variable that is overwritten inside a loop. The variable first holds the original input, and each prompt is then sent with the variable's current value appended after `Input:`:

```python
result = input
for i, prompt in enumerate(prompts, 1):
    print(f"\nStep {i}:")
    result = llm_call(f"{prompt}\nInput: {result}")
    print(result)
return result
```

Here `llm_call`, imported from `util`, makes the model call, and every intermediate result is printed. This loop is the body of `chain(input: str, prompts: list[str]) -> str`, the non-production Python sample of prompt chaining in Anthropic's December 2024 Claude Cookbook notebook "Basic workflows".